To have Claude enter public Slack channels by name, with no member inviting it each time, an Owner of the Claude organization defines name patterns for Claude Tag. The match triggers a join when a public channel is created or renamed. Public channels that already exist and match are joined as well when the Owner adds a channel-name prefix for on-call. The name-matching setting is called auto-join channel patterns.